**I opened the model picker while talking to Claude Code and my recording ended. Another time it said something about the terminal detaching. What's going on?**

Those are two separate reasons for a tap-mode voice recording to end in the Claude Code CLI, and the footer names each one.

The model picker case shows `dictation stopped: the prompt lost focus`. You get this message when a panel, such as the model picker, opens during a recording, or when you open the transcript viewer.

The other message is `dictation stopped: the terminal detached`. It relates to background sessions and means that the last terminal still attached to the background session detached from it.

A recording that stops by itself leaves your dictated words unsent in the prompt, where `Enter` sends them.